**Which Asana tools for Claude end in "_preview"**

Among the 15 tool names shown on the Claude marketplace page for connecting Claude to Asana, exactly three carry the ending `_preview`. The one whose name concerns searching tasks is `search_tasks_preview`. For task creation the name is `create_task_preview`, and for project creation it is `create_project_preview`. All three belong to the Asana connector, which gives access to Asana's Work Graph from Claude.